Before a client can add server-held information to a prompt, it has to ask the Model Context Protocol (MCP) server for that content and receive it back. In MCP, such information is called a resource, and fetching it takes one request and one reply. The reply, which holds the resource's actual content, is a ReadResourceResult. The request that prompts it, sent by the client's code to the server, is named ReadResourceRequest.